**Preserved thinking and the prefix check in Message Batches**

With preserved thinking on the Claude API, each `thinking` block that Claude produces records what came before it. When the block is sent back later, the API runs a prefix check. The block fails if earlier content changed after Claude produced it, or if a thinking block between others was left out or moved. An ordinary Messages request can then be rejected with a 400 error whose text includes "The block is bound to a different conversation."

The setting that controls the reaction to a failed check is `thinking.block_binding.prefix_mismatch_behavior`. The Message Batches API treats this setting in its own way, one item at a time.

The first difference concerns the unset case. A batch item that says nothing about `prefix_mismatch_behavior` never gets the 400 error. The API drops the invalid thinking blocks, or, on some models, it can let them through. A developer who watches only for failed items therefore learns nothing about whether that item's history was altered.

The second difference is how a strict item fails. When an item sets `prefix_mismatch_behavior` to `"error"` and one of its thinking blocks doesn't pass the prefix check, that item resolves as `errored`.

The setting's location follows from the structure of a batch. Every item has its own `params`, and the `block_binding` object belongs inside that item's `params.thinking`. This fragment shows the relevant part of one item:

```json
{
  "params": {
    "thinking": {
      "type": "adaptive",
      "block_binding": {
        "prefix_mismatch_behavior": "error"
      }
    }
  }
}
```

Because the object lives in the item, two items in one batch can carry different values, or one can set the value while the other omits it.